**Worked example: following one Bundle credential through the Activity Feed**

Suppose a Claude Enterprise organization uses the beta Claude Tag API and keeps a credential in a Claude Tag Bundle. The letters below stand in for real IDs. A rule, in event names, is a domain entry or the hosts and paths that get a credential.

**Added.** The feed records `ccr_agent_proxy_credential_created` with A in `credential_id`. It also records `ccr_agent_proxy_rule_created`, with A in `injected_credential_id`. Call its `rule_id` R.

**Renamed.** A new name records `ccr_agent_proxy_credential_updated`, again with A in `credential_id`. Changed hosts or `auth` trigger that event too.

**Secret replaced outside the API.** Suppose this replacement records `ccr_agent_proxy_credential_rotated`, with A in `previous_credential_id` and B in `credential_id`. The credential's `id` is now B.

**An unexplained rule event.** Later, an event with `rule_id` R names no credential. To resolve it, find the `ccr_agent_proxy_rule_created` event for R, which works only if the feed recorded one. Its `injected_credential_id` gives A. Then look for a later rotation event that has A in `previous_credential_id`. One exists, and its `credential_id` gives the new ID, B. Had `injected_credential_id` been unset on the creation event, that would fit a domain entry, whose own `id` is the value in `rule_id`.

**Deleted with the API.** The feed records `ccr_agent_proxy_credential_deleted` with B in `credential_id`. The accompanying `ccr_agent_proxy_rule_deleted` event holds B in `cascade_trigger_credential_id`. That field differs from the one on `ccr_agent_proxy_rule_created` and `ccr_agent_proxy_rule_updated`, which identify a credential through `injected_credential_id`.